**Ran `helm upgrade` on the server chart 50 days before our environment key's expiry. Am I done? Self-hosted Claude Managed Agents on Kubernetes.**

One command is left. The upgrade stores a new key in the Secret, and the dispatcher, which polls the server for work, needs a restart to read it. The full renewal of the chart-created environment key is this pair, run from the top directory of the installed release's archive:

```bash
helm upgrade cma-server kubernetes/server/chart --namespace cma-server -f cma-server-values.yaml --wait
kubectl -n cma rollout restart deployment/cma-dispatcher
```

Run both at least once in the key's last 60 days. Your timing is fine, since the upgrade stores a new key only when the current one expires within 60 days. Keys that you created yourself for your own workers aren't renewed by these commands.